"Is there a separate call for follow-ups?" asks a developer building a kitchen-renovation estimator. The opening request works, and now homeowners want to add "swap in quartz counters" without starting over.

No second mechanism is needed. In Claude Managed Agents (beta), the `user.message` event both starts the agent's work and continues it. The Python call is identical for the first request and for later ones:

```python
client.beta.sessions.events.send(
    session.id,
    events=[
        {
            "type": "user.message",
            "content": [{"type": "text", "text": "Swap in quartz counters"}],
        },
    ],
)
```

One pause is beyond its reach. If the session's `session.status_idle` event has `stop_reason.type` set to `budget_reached`, a `user.message` won't resume it, because no event you send does. That session restarts when its budget is changed to a value above the consumed list cost or is removed.